A type mismatch stops the build of a dog-grooming appointment chat. The C# code takes a block from Claude's last reply and assigns it to a variable meant for the next request, and the compiler refuses.

On the beta Messages endpoint of Anthropic's C# SDK, replies and requests use separate types. A reply contains `BetaContentBlock` items, a request takes `BetaContentBlockParam` items, and the first is not assignable to the second. C# has no `.ToParam()` conversion either. The bridge is JSON: each response block has a `Json` property, and the param constructor accepts it.

```csharp
using System.Linq;
using Anthropic.Models.Beta.Messages;

// resp is a BetaMessage
var replyParams = resp.Content
    .Select(b => new BetaContentBlockParam(b.Json))
    .ToList();
```

The expression `new BetaContentBlockParam(b.Json)` wraps one block for resending. Thinking and compaction blocks stay intact when they are wrapped like this.